A button click, a menu selection or a slash command can each kick off a workflow that was defined ahead of time. The person using the interface picks the moment, so the workflow is under user control. In the Model Context Protocol (MCP), a server offers such predefined, user-triggered workflows through the primitive known as prompts.